**Q: How does the k12-lesson-differentiation science teacher plan wrap up?**

After the Formative Check, the science teacher plan in Anthropic's `k12-lesson-differentiation` skill closes with four headed parts: Anchor Activity, "Why this works (1)", "Why this works (2)" and Next Steps. The Anchor Activity, pulled with `from_shared: anchor_activity`, is the same student-facing task printed on every worksheet, plus one teacher-only line on when to deploy it. It must require the foregrounded SEP (Science and Engineering Practice) of the lesson. Each "Why this works" part presents one specific tier design choice with the reasoning behind it, so the plan explains two such choices in total. Next Steps comes last.